Whether a household has a plan decides part of what Claude retrieves from a planning platform such as MoneyGuide. Probability of success and the goals (name, initial expense and start year for each) depend on a plan existing. Net worth, given as a total with assets and liabilities, carries no such condition. The pull also includes the date the plan was last updated, though that date reveals nothing about what was changed. This list defines the plan snapshot in the `/pre-meeting` skill of Anthropic's Claude for Financial Advisors plugin.